**Still need Sonnet 4.6 in Claude Code?**

If you're on a Pro, Max, or Ultra plan and the `/model` command in Claude Code won't offer Sonnet 4.6, launch a new session with `claude --model claude-sonnet-4-6` to keep working on it. The model is missing from the picker because Anthropic took Sonnet 4.6 off the model list for those three plans on December 17, 2026.

```bash
claude --model claude-sonnet-4-6
```